**Design note: local servers and `.mcpb`/`.dxt` bundles in Code sessions (Claude Desktop on 3P)**

Plugins can bring remote MCP servers, local (stdio) servers, and servers packaged as `.mcpb` or `.dxt` files. An administrator of Claude Desktop on 3P who wants fewer locally run servers in Code sessions has several keys, and their reach differs.

*`isLocalDevMcpEnabled` set to `false`, with `allowedPluginMcpServers` unset.* The Code session refuses stdio servers from marketplace plugins, from plugins that users install themselves, and from definitions that users write on Claude Code's side. Servers of plugins that the organization requires or installs automatically are the exception. Remote servers from the affected plugins keep connecting. The limit leaves out the organization's managed servers (`managedMcpServers`) and the servers from the organization plugins directory, but that directory's `.mcpb` and `.dxt` files do fall under it.

*`allowedPluginMcpServers` set.* Managed servers and organization-directory servers continue to load. Adding `isLocalDevMcpEnabled` set to `false` on top stops the directory's `.mcpb` and `.dxt` files from starting. The directory's bundles are therefore restricted by `isLocalDevMcpEnabled` set to `false` both with and without the allowlist.

*The desktop extension keys.* In Claude Desktop 20.10192.0 or later, a Code session doesn't start the servers that plugins bundle as `.mcpb` or `.dxt` files when `isDesktopExtensionEnabled` is `false`. Setting `isDesktopExtensionSignatureRequired` to `true` has the same effect in Code sessions.

One dependency applies to the design. `isLocalDevMcpEnabled` and `allowedPluginMcpServers` reach the session as Claude Code managed policy, and a separate Claude Code policy, if the organization has deployed one, can replace that policy.